The Release channel setting in Claude Desktop for Mac and Windows is under Settings > Desktop app, where the user selects "Latest" (a new version about once a day) or "Stable" (the default). A switch to Latest affects the computer in use and takes effect the next time the app checks for updates. To check immediately, close Settings and select Claude > Check for Updates on Mac, or Help > Check for Updates on Windows. On Latest, About Claude displays "latest" after the version number.